**Q: My Power BI report is showing old numbers this morning and I don't know where to start. Which skill in the Power BI Skills - Automations.app plugin fits?**

Start with `power-bi-refresh-triage`. The plugin's listing in the Claude marketplace gives this skill a diagnostic job covering four kinds of trouble in Power BI: semantic-model refresh failures, stale reports, gateway issues and source changes. A report displaying old numbers is a stale report, so it falls within that list. The full description is "Diagnose Power BI semantic-model refresh failures, stale reports, gateway issues, and source changes." Power BI Skills - Automations.app also includes a similarly named skill, `power-bi-incremental-refresh`, but the listing describes that one as being for planning incremental refresh policies.